An `mcp_servers` override of `null` or `[]` asks Claude Managed Agents (beta) to create a session with the agent's MCP server list cleared. It is set in the `agent_with_overrides` object, which changes configuration for one session. The request returns a 400 error if the session's effective `tools` still includes an `mcp_toolset` entry referencing one of the agent's servers. The fix belongs in the same request: add a `tools` override that leaves those `mcp_toolset` entries out. Because that override replaces the agent's tools in full, it must list all the tools to keep.